**I'm using Anthropic's sample word-limit system prompt with Claude Opus 5.6. If a user says "under 100 words" once, does that stick for the rest of the chat? And is the cap now guaranteed?**

No on both counts. The sample text, which is meant for strict word or character limits, ends like this:

```text
A limit given with one request covers only that reply, and one set for the whole conversation holds for later replies until the user asks for something longer. Go over a limit rather than leave out safety information.
```

So a one-off "under 100 words" governs a single reply. A conversation-wide limit persists until the user wants something longer. The last sentence deliberately ranks safety information above the cap, which means Claude Opus 5.6 can still exceed the limit in order to include it.